**Q: I just installed the Rill plugin and I'm staring at an empty prompt box. What kinds of things can I actually ask it to do?**

The listing for the Rill plugin in the Claude marketplace suggests four prompts to try with a project in the Rill business intelligence platform:

- "Create a metrics view for my orders table with revenue and customer count measures"
- "Build a canvas dashboard summarizing sales by region"
- "Add an incremental model that ingests data from S3"
- "Profile the columns in my events model and suggest dimensions"

These span metrics views, canvas dashboards, data models and data profiling. The plugin offers data profiling through its MCP (Model Context Protocol) connection, which requires a running Rill Developer server on `localhost:9009`.